**The Zoom plugin's React Native common-issues guide**

The Zoom plugin, found at `partner-built/zoom-plugin` in Anthropic's knowledge-work-plugins GitHub repository, is a Claude plugin for planning, building and debugging Zoom integrations. Among its files is a troubleshooting guide for the Zoom Meeting SDK on React Native, titled "Common Issues". The guide has five entries: `joinMeeting` failing immediately, `startMeeting` failing, provider/hook misuse, iOS-specific initialization issues, and an Android language crash risk. Each entry gives one to three short checks or warnings.